**Ranges and shared roles in a combined summary**

A security deposit of "$450,000-$787,500", a floor area of "15,000-25,000 square feet" and two companies under "Sublessee" all appeared in a single summary of three subleases joined into one text. The sublessor line likewise named Apex Innovations, Inc., "later identified as TechHub Enterprises, LLC". This was the printed result of meta-summarization (summarizing chunks, then merging them) in the Claude Cookbook's "Summarization with Claude" guide of August 7, 2024, whose code assigns the chunks to `claude-haiku-5-5` and the merge to `claude-sonnet-5-5`.